**Timeout, retries and headroom: a pre-launch latency check**

The timeout and retry settings of a Claude SDK client, together with rate-limit headroom (spare room below the Claude API's rate limits), affect the slowest end of an application's latency. Any application with a latency target should compare the client's timeout and retry configuration with that target. It should also leave headroom, so that requests rejected with a 429 error and then retried do not become the tail of the latency distribution.